How can Claude Opus 4.6 produce a 200K-token response when synchronous Messages API calls stop at 128K? The job has to go through the Message Batches API, where a beta option allows as many as 300K output tokens. Eight other models support that option: Claude Opus 5.5, Opus 5, Opus 4.8, Opus 4.7, Sonnet 5.5, Sonnet 5, Sonnet 4.6, and Haiku 5.5. The beta header that turns it on is `output-300k-2026-03-24`.